An infrastructure engineer runs Claude Code on a cloud virtual machine in auto mode, the permission mode in which actions can be approved automatically. After an upgrade, a step that fetches credentials from the machine's cloud metadata no longer goes through without a check, and she wants to know what changed.

Claude Code 2.1.257 added a Containment Escape rule to auto mode. Under it, three kinds of action are no longer auto-approved: cloud metadata-credential fetches, egress evasion (getting around limits on outbound traffic), and cross-tenant reach (reaching into another tenant's resources). There is one condition that lifts this: the actions can still be auto-approved when the environment marks them as expected. Her metadata fetch falls under the first kind, so it is not auto-approved unless her environment marks it that way.